**Is there a separate confirmation class for MCP tool calls in Claude Managed Agents? I've hunted through the Java SDK for an "Mcp" version and may be chasing nothing.**

You can stop looking, because one class answers both kinds. In the Anthropic Java SDK the incoming events differ: agent tool calls use `isAgentToolUse()` / `asAgentToolUse()`, and calls to MCP server tools use `isAgentMcpToolUse()` / `asAgentMcpToolUse()`. Each variant exposes `id()` and `evaluatedPermission()`, and each is confirmed with `BetaManagedAgentsUserToolConfirmationEventParams`.

```java
var ask = Optional.of(BetaManagedAgentsAgentEvaluatedPermission.ASK);

if (event.isAgentToolUse()) {
    var call = event.asAgentToolUse();
    if (call.evaluatedPermission().equals(ask)) confirm.accept(call.id(), approve(event));
} else if (event.isAgentMcpToolUse()) {
    var call = event.asAgentMcpToolUse();
    if (call.evaluatedPermission().equals(ask)) confirm.accept(call.id(), approve(event));
}
```

Here `confirm` is your helper that sends that confirmation event, and `approve` is your decision function, which should deny when unattended.